**Grouping workspaces by department code**

Staff at a real estate group set a cost code on each claude.ai project. A developer building a department directory pages through all projects and finds no codes in the results.

In the Compliance API for Claude Enterprise, List projects doesn't return tags. Get project details does, in a `tags` object that maps each key to its current value:

```json
{"tags": {"cost_code": "CC-4410"}}
```

Collect the project IDs from the list, then request details for each one. The object is never `null`. It is `{}` in cases such as a deleted project or an organization that isn't eligible for tags, so an empty object has several possible causes. If the API can't read the tags, the request returns a 503 error. Retry with backoff, and don't record the project as untagged.